The address cyber-defenders@anthropic.com is one of two contact routes Anthropic gave at the end of "Seven security projects for defenders to start now" (December 18, 2026); the other is the reader's account team. Anthropic invited defenders to use either one to share what they have tried in their organization, what has and hasn't worked, and where they still need support.